**Programmatic tool calling: what reaches Claude**

Programmatic tool calling sends Claude just one thing from a run of tool calls, which is the final output of the script Claude wrote. The individual tool results stay out of Claude's context. They go to the script in the code execution container, which processes them with normal control flow, for example by looping over records and keeping those that match a condition. The feature is server-side in the Claude API.